# Self-test: four scenarios on EFS customer-owned storage

Enterprise Frontier Safeguards (EFS) is a beta feature that can use a bucket owned by the customer. Try each scenario before reading its answer.

**1. An organization has three buckets: one Active, one Draining and one Ready. Which does Anthropic check each day?**

The **Active** and **Draining** ones. The daily check covers every bucket that a workspace uses and every bucket that shows as **Draining** (unused now, used before). Anthropic also checks a bucket before a workspace first uses it.

**2. Today's check passed. Are the bucket's IAM roles for Transcripts and Safety Cases working?**

That is still unknown, because the daily check can pass while those roles fail.

**3. The Draining bucket fails its check. What changes, and who hears about it?**

The label doesn't change: it remains **Draining** and does not become **Failed last check**. Anthropic usually sends an email anyway, to the organization members who can manage encryption keys. On Claude Platform on AWS and on Claude Models on Google Cloud (Anthropic managed), the usual recipient is the person who completed the organization's setup. For an Amazon S3 bucket, the Admin API's `draining` status also carries `healthy` and `last_checked_at`, which describe the latest check.

**4. A script calls the Admin API's `GET /v1/organizations/external_storage` for Amazon S3 destinations and can't find the oldest of 30 buckets. Why?**

Results come newest first with 20 on a page, so the oldest bucket is on the second page. The script can send the response's `next_page` value as `?page=`, or use `?limit=` to request up to 1,000 results per page.